**Q: Is cross-session messaging just another name for subagents or agent teams in Claude Code?**

They cover different scopes. Cross-session messaging passes messages between separate Claude Code sessions, such as two terminals, parallel worktrees, or a session on another machine or in the cloud. Subagents and agent teams cover messaging within a single session or team.

Across sessions, Claude sends only plain text, and structured agent team protocol messages stay within the team. The features do share the `SendMessage` tool, so a permission deny rule for `SendMessage` also removes messaging to subagents and agent-team teammates.

Cross-session messaging requires Claude Code v2.1.224 or later on macOS, Linux and WSL 2, and v2.1.234 or later on native Windows.